A senior backend engineer already uses an editor feature that finishes his lines as he types. When his manager proposes a newer kind of AI assistant, he asks what it would do that his current setup doesn't.

The newer category is the agentic coding tool, and Anthropic's Claude Code is one. Anthropic's article "How to scale agentic coding across your engineering organization" says these tools differ from basic code completion in two ways: they understand broader context, and they handle multi-step tasks. The article adds that they can plan approaches and work through implementation details with less hand-holding than earlier AI coding assistants.

For this engineer, the comparison is between help with the line at his cursor and help with a task that has several steps. The article's claim is "less hand-holding," which is a relative statement and not a promise of none.